The Microsoft 365 connector has vanished from Claude Desktop at a veterinary group, minutes after Lucía, the desktop support technician, edited its permission list. She expected that a mistyped name would just be skipped.

The `scope` field of the local Microsoft 365 connector accepts only scopes that the connector can use. When the `managedMcpServers` entry contains a scope name that isn't recognized, the entire entry is rejected at configuration load, and the connector does not appear. One bad name is enough, even when every other name is valid. The app's main log records an error that lists the valid names. Lucía opens that log, compares the valid names against what she typed in `scope` (shown as **Access** in the admin console and the in-app configuration window), and corrects or removes the unrecognized one.